Adaeze is adding features to an Electron app that an events company uses to host online sessions through Zoom, and older parts of the code already call webinar functions. She wonders which parts of the SDK are safe to build on. The troubleshooting notes in the Zoom plugin for Claude report that the crawled API reference for the Electron Meeting SDK marks deprecations in several areas, including webinar modules and some setting-related modules. The notes give two actions. New code should avoid taking dependencies on deprecated modules. Where legacy support is required, the deprecated modules should be isolated behind adapter interfaces, meaning a layer of her own code that the rest of the app calls instead of the module directly. Adaeze therefore wraps the existing webinar calls and keeps new work off them.